Claude Fable 5.2's token prices compare with Claude Opus 5.5's as follows, in USD per million tokens, with fast mode prices for the Claude API:

| | Claude Opus 5.5 | Claude Fable 5.2 |
|---|---|---|
| Standard input | $4 | $8 |
| Standard output | $20 | $40 |
| Fast mode input | $8 | $16 |
| Fast mode output | $40 | $80 |
| Prompt cache reads | $0.20 | $0.20 |

Input and output rates double at both speeds when traffic moves to Claude Fable 5.2. Prompt cache reads are priced the same on these two models.